**Can a SessionStart hook know which agent I launched Claude Code with? I'd like to load different context for each one.**

Yes. Look at `agent_type` in the JSON that Claude Code passes to the `SessionStart` hook. The field holds the agent name, and it is present when you start Claude Code like this:

```bash
claude --agent <name>
```

`agent_type` is one of the optional `SessionStart` input fields, alongside `model` and `session_title`, so your script shouldn't assume it is there. Check for the field first, use its value to choose which context to load, and keep a default path for sessions where the input doesn't include it.